**Worked example: one edit in the StockPilot workshop, from request to eval**

Suppose a learner in StockPilot, the Code with Claude 2026 workshop on decomposing an inventory agent, asks Claude Code to delete the `list_low_stock` tool. The workshop's `.claude/CLAUDE.md` prescribes the order of work.

An explanation comes first, limited to one short paragraph. Evidence follows: Claude Code is instructed to run `list_low_stock` and show its 400-row output before removing it. The same rule covers other changes. Before enabling the `forecasting` skill, it is to open that skill's `SKILL.md` and quote the JSON contract that fixes the handoff, and before saying "this is slow," it is to count the tool calls in the actual transcript.

The edit comes next, with no refusal and no need for a second request. One sentence then describes what changed and names the eval task that should flip. A single question checks understanding, and the session moves on.

Testing the prediction takes an extra step whenever `agents/starter/agent.py` has been edited. The agent config lives on the servers of Claude Managed Agents, so the local change has no effect there until it is redeployed:

```bash
uv run deploy starter
uv run evals --agent starter --task F1,F2,F3
uv run evals --compare starter
```

The second command runs a subset of tasks, and `--task F3` would run just one. Omitting `--task` runs the full suite of 12 tasks in about 5-8 minutes. The third command compares the before agent with the starter agent. The before agent is the read-only reference and runs locally on the raw Messages API, so `--agent before` never needs a deploy.